A shared compute server at a research lab kept running small scripts from students' add-ons whenever they connected from Claude Desktop. The lab's administrator, who manages a third-party (3P) deployment, wanted those scripts stopped.

The scripts are SSH plugin hooks. Claude Desktop v7.37095.0 (2026-11-24) changed how they are controlled, through `allowManagedHooksOnly` in Claude Code's managed settings. The effect depends on where it is `true`:

- On an SSH host, it stops the hooks on that host.
- On a person's computer, it keeps plugins' `hooks` folders off SSH hosts and stops those hooks on the computer.

In either place, a new settings file needs `"parentSettingsBehavior": "merge"` to keep Desktop's policy:

```json
{
  "parentSettingsBehavior": "merge",
  "allowManagedHooksOnly": true
}
```

He set it on the server, since only that machine was the problem.